Complex workflow creation would go to Claude Opus, while real-time execution would be handed afterward to faster models like Haiku. That division of labor was the plan Anthropic's case study described for a cost monitoring tool in which customers state their goals in plain English and Claude creates the automation. The tool is Agent Composer, from the FinOps (cloud cost management) company Pelanor.